# Inspecting a message whose role you don't know

Logging and filtering code often receives a request message of any role. In the Claude API SDK versions that send API version `2026-10-21`, `MessageParam` (and the beta `BetaMessageParam`) is a union with one type each for user, assistant and system messages, and each language reads that union differently.

**C# (`Anthropic` v13).** The union exposes `Role` and `Content` as read-only properties, so a `with` expression belongs on the role's class. `Role` holds a `MessageParamRole` or a `BetaMessageParamRole`:

```csharp
if (message.Role.Value() == MessageParamRole.Assistant) { }
```

`TryPickUser`, `TryPickAssistant`, `TryPickSystem`, `Switch` and `Match` reach the underlying class.

**Go (v2).** The `MessageParamRole` and `BetaMessageParamRole` types and their constants no longer exist. The field that is set tells you the role:

```go
if message.OfUser != nil {
	blocks = message.OfUser.Content
}
```

For the role as text, `message.GetRole()` gives a pointer to a `string`, which is `nil` when no field is set.

**Java (v3).** `role()` behaves as in v2, and `content()` returns a `MessageContentParam`. The methods `_role()`, `_content()` and `_additionalProperties()` moved to the role's class, which `asUser()`, `asAssistant()` or `asSystem()` returns.

**Missing content in beta.** A beta system message may carry no content, and the reader has to allow for that. C# reports it as a `null` `BetaMessageParam.Content`. Java's beta `content()` returns `Optional<BetaMessageContentParam>`. In TypeScript (`@anthropic-ai/sdk` v1) the value can be `undefined`, so ruling out a string doesn't prove that you hold an array:

```typescript
const types = Array.isArray(message.content) ? message.content.map((block) => block.type) : [];
```

The TypeScript type `BetaMessageParam["content"]` also includes `undefined`. `BetaMessageContentParam` describes the content of a user or assistant message.